**Q: Isn't how long an agent thinks just determined by which model you pick for it?**

Not in Shahboz Ibragimov's setup on Claude Managed Agents (beta). The Anthropic Japan business development representative wrote on October 16, 2026 that he sets each agent's effort level separately from its model. Effort level is how long the model thinks before it answers. Across his fleet, called the Nakama, he raises it only where the reasoning is hard. His example was Henji, the agent that drafts replies to customer emails, which ran on the smaller Sonnet model with raised effort. He counted running every job on the biggest model at the highest effort level among the most common mistakes.